A shelved branch of a ticket-resale helper is being revived. It switched on a checkout tool partway through a chat, and neither its beta header nor its message blocks match what the developer finds in current examples.

The branch dates from the earlier previews of mid-conversation tool changes, whose header and block shapes are both deprecated. Replacing only the header leaves half the job undone. The current beta takes `inline-tools-2026-09-15` or `mid-conversation-tool-changes-2026-07-01` (the only option on Bedrock Mantle and Vertex), with `tool_addition` and `tool_removal` blocks on a system message appended to `messages[]`:

```python
{"role": "system", "content": [
    {"type": "tool_addition", "tool": {"type": "tool_reference", "name": "checkout"}},
]}
```

Because it is added by reference, `checkout` must be declared in `tools[]`, with `"defer_loading": True` to start hidden. A removal must sit immediately before an assistant message or last in `messages`. Claude Opus 5.6 supports the feature; Claude Sonnet 5 does not.